**When a bucket doesn't pass Anthropic's checks**

Suppose you ask Anthropic, through the Claude Admin API's activate request, to verify a Google Cloud Storage bucket for customer-owned storage (Enterprise Frontier Safeguards, beta), and a check fails. Recovery starts with the `message` values under `error.details.failed_checks`: carry out each one. A repeated Terraform apply needs a 10-minute wait before you send the request a second time. If a message says to create new External Storage, meaning a new Anthropic record of a bucket, the new one is what you activate. You can recognize this case by a 400 status with `error.details.error_code` equal to `storage_verification_failed`.